The design sketch for a food-safety training app shows a queue, a worker and a second outbound call. Their job is to catch questions that Claude Fable 5.2 (`claude-fable-5-2`) declines and resubmit them to a different model.

Those boxes can be erased when the app calls the Claude API with the server-side `fallbacks` parameter, a beta feature. On a policy decline, the API itself re-runs the same request on the fallback model inside the same call. The client sends one request and issues no second one. A Python call to `client.beta.messages.create` opts in with `betas=["server-side-fallback-2026-07-01"]` and `fallbacks=[{"model": "claude-opus-4-8"}]`.

The fallback model can refuse too: a final `stop_reason` of `"refusal"` means the whole chain declined. The Batches API rejects `fallbacks`, and on Amazon Bedrock, Vertex AI, Microsoft Foundry and Claude Platform on AWS the client-side `BetaRefusalFallbackMiddleware` is used instead.